A 40% cut in food spending was reported for a partner agency that stopped paying grocery-store retail margins for supplemental food. The switch followed a comparison made with Claude in Excel, which set the agency's purchases and prices beside the at-cost rates available to a food bank from its retail partners. After seeing the numbers, the agency began buying all of its food through that food bank, the first agency to do so. The result was reported by Montgomery County Food Bank in Texas, whose sourcing team led the exercise, in a Claude customer case study.